High-stakes decisions such as restructuring an organization or making major infrastructure changes call for a step in which stakeholders examine an agent's proposal before it acts. The workflow for this has four stages: plan, review, approve, execute. A saved plan file is the artifact that people look over in the review stage. The Claude Agent SDK feature behind the workflow is plan mode, enabled in Python through `ClaudeAgentOptions(permission_mode="plan")`.